**I saved the response `id` from my create call and pass it on every turn. Turn two works, turn three doesn't. Why?**

You have already spent that `id`. In a Claude message thread (Messages API beta, header `message-threads-2026-08-12`), each response `id` can be continued only once, and you always continue from the latest one. Turn two continued the create response, so turn three must name the `id` that turn two returned:

```json
"thread": {"type": "continue", "previous_message_id": "<previous response id>"}
```

Overwrite your stored value after each response. A thread is append-only, so the conversation grows only at its end. In `messages`, include just what has been added since that latest response.